**The standalone `jsonschema_description` tag in Go**

`jsonschema_description:"..."` is a struct tag that holds only a parameter's description. It is one of two forms accepted by the tool runner in the Claude Go SDK, a beta helper that executes tools and derives their schemas from input structs. The alternative is an inline `description=...` entry within the `jsonschema:` tag. On the documented `Location` field, the separate tag carries the text and `jsonschema:` is left with just `required`.

```go
Location string `json:"location" jsonschema:"required" jsonschema_description:"The city and state, for example, San Francisco, CA"`
```